**Q: We've deployed the tenant allowlist header on our proxy. That stops staff from using their personal Claude accounts on our network too, doesn't it?**

It does not. The `Anthropic-Allowed-Tenant-Ids` header restricts which Claude for Government tenants can be reached from your network, and it applies only to Claude for Government traffic. Personal Claude accounts use `claude.ai`, a separate host, and this restriction does not govern access to it. What the header does cover is every route into Claude for Government itself: the web and desktop applications, Claude Code, the Claude for Microsoft 365 add-ins, direct API calls, SCIM directory provisioning, the Compliance API and the Analytics API.